**`--config` in the MCP Inspector**

The `--config` option launches the MCP Inspector read-only against a config file, such as one belonging to another MCP client. It guarantees that the file is served as-is and is never written, seeded or migrated.

```bash
mcp-inspector --config ~/Library/Application\ Support/Claude/claude_desktop_config.json
```

This example uses Claude Desktop's config. It is the alternative to importing for anyone who wants the catalog, the Inspector's writable server list, left untouched.